Meaning to open up every route on a reporting API, a data team admin named Leila typed `/*` as a path, and now Claude can't reach the routes she expected.

On a Claude Tag authorization server connection, `*` in a path matches only a literal `*`, while a plain listed path such as `/graphql` already covers everything under it. The stray `/*` can live in two places. Leila looks first under **Path prefixes** in the connection's **Edit connection** dialog; if it's there, she deletes it and saves.

The other place is **Allowed API paths**, a list entered when the server was connected and not shown in the console. A `/*` there can be changed only by removing the server and connecting it again. Before removing it, she collects the server's values, since some can't be read back from the console.